**Q: My eligibility list download from the Claude API came back 404 with `eligibility_list_file_retired`. My guess is that this version's file has been retired and I should move to the newest version. Correct?**

Correct. In the Eligibility Lists endpoints of the beta User Profiles area, `eligibility_list_file_retired` comes with HTTP status 404 and means that the version's file has been retired. The fix is to list the versions again with `GET /v1/user_profiles/eligibility_lists`, which returns them newest first, and download the newest. The error's `details` is a `BetaEligibilityListFileRetiredErrorDetails` object:

```json
{"error_code": "eligibility_list_file_retired"}
```